**I want to show my team async tools actually doing something. What would a convincing demo look like on the event stream?**

Send a message while a tool call is open. In a Claude Managed Agents (beta) session with async tools, the agent can respond before the call's result arrives. Ask for a deploy, then send a `user.message` while your `deploy` custom tool runs. One possible order, with the intermediate status events omitted:

```text
agent.custom_tool_use      E1, deploy
user.message               "While that runs, draft the release note."
agent.message              the draft
user.custom_tool_result    E1
agent.message              the outcome of the deploy
session.status_idle        end_turn
```

You send the two `user` events, and `E1` is the ID of the call's event. Other orders are also correct, so neither the demo nor your client should depend on the draft coming before the result.